Self-hosted sandboxes in Claude Managed Agents handle memory stores (beta collections of text documents that persist across sessions) without a live mount. Your environment worker downloads every attached store into the sandbox before the agent's tools run, then keeps the local copy synchronized with the store. Check the platform first: on Claude Platform on AWS, sessions on self-hosted environments can't attach memory stores, and Claude Models on Google Cloud (Anthropic managed) doesn't support them for such sessions either.